No eval exists for the "what's in the sky tonight" feature of a stargazing app, yet its developer has two ways to cut Claude API spend there: cache the fixed prompt, and move to a cheaper model. She proposes reading six answers before and after, then shipping both.

That check is enough for only one of them. Prompt caching is a free win, a lever that lowers cost without lowering output quality. It can be applied on a path with no eval, measured on cost only and reported as such, with her manual before/after look at a handful of real answers as the gate.

The model change is a tradeoff, like effort and budgets, because it exchanges cost for intelligence. A spot-check never clears a tradeoff. It remains an unapplied proposal until an eval covers that feature.